# Code review: echoing a Claude Tag domain entry back as an update

**Change under review.** A sync job uses the Claude Tag API, which is in beta and limited to Claude Enterprise organizations, to edit domain entries, the allow and block rules in a Bundle. The job reads an entry, then sends an update to `POST https://api.anthropic.com/v1/organizations/claude_tag/bundles/{bundle_id}/domains/{domain_id}`. To add `^/guides/` to an allow entry that already has `^/docs/`, it builds this body:

```json
{
  "type": "bundle_domain",
  "id": "apr_01Tk7mWb4XcQ9dF2yLs8Vn3e",
  "read_only": false,
  "match": {"path_patterns": ["^/guides/"], "condition": null},
  "action": {"type": "allow"}
}
```

**Comment 1: strip the response fields.** This endpoint takes `match`, `action`, or both. When the job returns an entry that it read, only those two belong in the body, so drop `type`, `id`, and `read_only`.

**Comment 2: remove `condition`.** The Claude Tag API can't set `match.condition`. Leave the key out.

**Comment 3: this loses `^/docs/`.** A list in an update overwrites the stored list. Send both patterns.

**Comment 4: send less.** Omitted fields keep their values, including those nested in `match`. The action isn't changing, so the whole body can be:

```json
{
  "match": {"path_patterns": ["^/docs/", "^/guides/"]}
}
```

**Comment 5: use `read_only` as a guard.** The job reads this field and ignores it. When it is `true`, the entry is readable, but both an update and a delete fail with `400` and `domain_read_only`. Skip those entries and list them in the job's output.